**A small tool set does not make an unknown repository safe**

You might expect that removing `bash` and the web tools lets an agent safely work in any codebase. On Claude Managed Agents (beta), the caution about mounted GitHub repositories applies with any tool. An agent that has only `read` still loads the repository's skills and treats them as its instructions, and no review step comes in between. Those skills are taken from the `.claude/skills` directory. Limit mounts to repositories whose contents you trust.